# How configuration changes reach Claude Desktop from the Enterprise Admin Console

The Enterprise Admin Console is the browser console, hosted by Anthropic, that holds an organization's Claude Desktop 3P configuration. In that deployment, the app downloads its settings from Anthropic and sends model requests to the organization's own inference provider.

The app reads changes when it launches. While it runs, it also looks for new settings about every 10 minutes by default, and again after the device wakes.

Whether a change takes effect at once depends on the setting and on the app version. Some settings, such as the token limit and the banner, apply without a relaunch. Later versions extend that group:

- **Claude Desktop 20.10192.0 or later**: turning Auto mode on or off, and turning on artifacts, Design, or Slides.
- **Claude Desktop 20.12914.0 or later**: a change to the model list, turning off Design or Slides, and adding a workspace folder that Claude can write in.
- **Claude Desktop 20.24353.0 or later**: further changes, such as those to the organization's instructions, to the allowed SSH hosts, and to many managed MCP servers.

One exception cuts across these lists. When some other change needs a relaunch, a newly enabled feature, a changed model list, and an added folder all wait for that relaunch.

For settings that need a relaunch, the user gets 24 hours to do it. After that period the app requires a restart and restarts itself once it has been inactive for 2 minutes. From Claude Desktop 20.12914.0 onward, that restart can be held for up to six more hours for the user's unfinished work.